A developer named Ines is evaluating options for a bike-rental business. The owner's questions are practical: can an AI assistant set up a purchase, return money when a rental is called off, and show what has moved through the payments account?

The PayPal MCP server in the Claude marketplace, which enables AI agents to interact with the PayPal platform, lists tools named for each question:

- Orders: `create_order`, `get_order` and `pay_order`
- Refunds: `create_refund` and `get_refund`
- Transactions: `list_transaction`

Ines can answer the owner from these names. Setting up a purchase corresponds to `create_order`, with `get_order` and `pay_order` named for retrieving and paying an order. Returning money corresponds to `create_refund`, and `get_refund` is named for retrieving a refund. The question about account activity points to `list_transaction`, which the listing spells in the singular.